During a code review, Sam notices that a junior colleague typed a memorable phrase straight into a config file as the signing secret for developers' Claude login tokens. The file is about to be committed to the team's repository.

The file is `gateway.yaml` for the Claude apps gateway, and its required `session` section covers the bearer tokens that the gateway mints: their secret and their lifetime. Secrets such as `jwt_secret` should not be written directly in the file. Sam generates a random value:

```bash
openssl rand -base64 32
```

He stores it in an environment variable and references it:

```yaml
session:
  jwt_secret: ${GATEWAY_JWT_SECRET}
  ttl_hours: 1
```

The gateway resolves `${GATEWAY_JWT_SECRET}` at boot, and boot fails if the variable is undefined. `session.ttl_hours` sets the token lifetime; `1` is the value shown in Anthropic's example configuration.